**Beta on every listed platform**

Whichever listed platform hosts a Claude agent, readable progress updates in `thinking` blocks are offered there as a beta. The list covers Microsoft Foundry, Claude Models on Google Cloud in its Google-managed and Anthropic-managed forms, Claude Platform on AWS, Amazon Bedrock and the Claude API. One platform has its own delivery rule: with Amazon Bedrock's bedrock-runtime, the beta name belongs in the `anthropic_beta` array of the request body. The name of this beta is `thinking-display-updates-2026-08-18`.